**What does a plain text citation look like in a Claude API response?**

*Writing a renderer. Where do citations live in the response, and what fields come back for a plain text doc?*

They sit in the `citations` array of a `text` block within the response `content`. For plain text documents the citation type is `char_location`. With a document titled "My Document" containing "The grass is green. The sky is blue.", a block can look like this:

```json
{
  "type": "text",
  "text": "green",
  "citations": [
    {
      "type": "char_location",
      "cited_text": "The grass is green. ",
      "document_index": 0,
      "document_title": "My Document",
      "start_char_index": 0,
      "end_char_index": 20
    }
  ]
}
```

`document_index` identifies the document, counting from 0. The character range is 0-indexed with an exclusive end, and the 20 characters here include the trailing space.